Kwame tested a new review rule, the results looked good, and Claude recommended keeping it. The rule is still on his feature branch, and he wants his team's reviews to start applying it.

He tested it with `/eval-builder`, the public beta Claude Code command (Claude subscription, v2.1.346 or later) that scores `/code-review` against past bugs. One step remains: to make `/code-review` follow the rule, he merges `REVIEW.md`, the review rules file at the repository root, into the default branch.

The merge reaches further than the command. The managed Code Review service, which comments on pull requests on GitHub, reads the same file, so its reviews can change too. The `/eval-builder` scores are for the `/code-review` command only. The service runs its own review, and its results can differ from what Kwame measured.